A developer who wants control over what an agent retains across sessions can export that material, manage it through the API, and choose what stays. These options exist because each memory is stored as a file. Anthropic gave this explanation for memory in Claude Managed Agents when its claude.com changelog announced the feature's public beta on April 23, 2026.